**A credential that reaches no further than one workspace**

If your organization has several workspaces and a service creates Claude Managed Agents (beta) sessions in just one, its Claude API credential should cover that workspace alone. On Claude Models on Google Cloud (Anthropic managed), don't rely on the workspace boundary until you have reviewed access through Google Cloud IAM. There are two recommended ways to get this narrow reach: where you can, a Workload Identity Federation rule enabled in that single workspace, and otherwise an API key scoped to it.